# Troubleshooting: members can't publish plugins to a Claude organization

These entries apply to Claude Team and Enterprise organizations, where members publish a plugin they made to the organization's library. Most symptoms trace back to the **Publishing** setting under **Policy** in **Organization settings**. That single setting governs whether members can publish and whether requests wait for review, for plugins and skills alike.

**A member can't find Publish to org on their plugin's page.**
Check whether **Publishing** is **Off**. With that value, members can't publish, and **Publish to org** isn't shown to them.

**Requests that were waiting have disappeared.**
Turning **Publishing** to **Off** hides requests that were already waiting. They remain hidden until someone turns publishing back on.

**A member submitted a plugin, but colleagues don't have it.**
Under **Requires review**, a submission reaches no other member until a reviewer approves it. Look for the request under **Requests** in **Organization settings**.

**The reviewer can't select Approve.**
Look at the request's security scan. **Approve** is unavailable in three cases: the scan is pending, the scan failed, or the scan couldn't run. When **Approve** is available and the reviewer selects it, they then choose the plugin's availability for members.

**An Owner can't review one particular request.**
Nobody can review a request that they submitted themselves. Another Owner or Primary Owner can handle it, and on Enterprise so can a member whose custom role includes managing the organization's libraries.